**`attestations` on `org_library_submission_resolved`**

`attestations` is an optional array of objects on the `org_library_submission_resolved` activity, returned by `GET /v1/compliance/activities` in the Compliance API when a skill or plugin submission to the organization library is resolved. It holds the legal attestations given with the decision, such as "safe_for_phi". The array is empty when none were given. It is also empty on a second accepted record, the one written when publication completes after the acceptance.